**When tres-import-contacts checks the existing address book**

tres-import-contacts, a skill in the TRES Finance plugin for Claude Code, fetches the current TRES address book only when an import has 50 or more rows. That fetch shows which addresses already carry labels, so the user can see what will be created and what will be updated. Imports under 50 rows skip the step and go straight to importing, because downloading the whole address book for a handful of contacts adds unnecessary delay.